**Q: I'm new to Claude. What sort of visuals can it actually make inside a conversation, and what would I type?**

Claude's custom visuals (in beta, on web and desktop, in chat and Cowork) are diagrams, charts and interactive elements built inline for your question. Some examples of what Claude might generate:

- "Show me how this process works" can produce a flowchart.
- Uploading a CSV and asking "What does the data show?" can produce an interactive chart.
- "Help me decide between two different options" can produce a side-by-side comparison.
- "Visualize this system or concept" can produce a diagram alongside Claude's explanation.

Since the feature is in beta, Claude may not always choose a visual when you expect one.